**When a trailing-slash redirect works**

Suppose an organization's managed MCP server answers `https://tickets.example.corp/mcp` with an HTTP 308 or 307 that points to `https://tickets.example.corp/mcp/`. Only the final slash differs, so newer releases of Claude Desktop on 3P accept it. A redirect from an `http` server to a different host or path, or with another status code, is still not followed. Older releases decline every redirect from a managed server, the slash-only case included. The release that separates the two behaviors is Claude Desktop 20.10192.0.